On a corporate network, IT may need to allow HTTPS to two addresses before Claude Code can load the organization settings a session requires:

```text
api.anthropic.com/api/claude_code/policy_limits
api.anthropic.com/api/claude_code/settings
```

After verifying the connection and making that request, the user reruns the command or selects **Retry now**. These steps apply when the message says `the reply came from a network proxy, not Anthropic` or `could not connect`.